A localization studio has an agent translate a game's text using many parallel workers. The developer planned to copy the glossary file to each worker and collect their output files afterward.

No copying is needed with workflow runs in Claude Managed Agents (beta). A workflow run executes a program the agent wrote, with each agent in its own session thread, and all of those threads work in the session's sandbox. Every thread therefore works with the same files, including the files of a memory store that the session mounts.

Conversation history is different: each thread has its own. A glossary saved as a file in the sandbox is there for all the translators, whereas something said in one thread's conversation belongs to that thread's history.